To tell Claude about one specific spot in a file during a Claude Desktop Code session, a user can open the file in the Files pane and mark the spot directly. Clicking the + next to a line starts a comment, and so does selecting text and picking Add comment. The note travels with the next message the user sends. Claude Desktop added this commenting feature to the Code tab on 2026-10-01, in v2.19675.0.